Home energy auditors upload meter readings to an app that must always file a report through a function. Its developer, working with Claude Opus 5 on the Messages API, required the call and also turned on thinking by hand. The request failed.

These two settings conflict:

```text
tool_choice: {"type": "tool", "name": "file_report"}
thinking: {type: "enabled"}
```

The first is forced tool use, where `tool_choice` type `tool` or `any` obliges Claude to call a tool. The second is manual extended thinking, and pairing it with either type returns an error. Adaptive thinking is the mode compatible with forcing, so the developer can use it instead, though a forced response still carries no `thinking` block.

That compatibility covers only models that accept forced tool use. Claude Fable 5.2 and 5.1, Mythos 5.2 and 5.1, Opus 5.6 and 5.5, and Sonnet 5.6 and 5.5 return a 400 error regardless of thinking settings.